Grants to Anthropic's accounts are what let Anthropic access a customer's Google Cloud Storage bucket, and a customer-created key is what encrypts it. Custom roles and the bucket itself complete the list of items that the customer sets up in their own cloud account. This setup is the Google Cloud Storage version of customer-owned storage for Enterprise Frontier Safeguards (EFS), a beta offering.